Kwame is an Admin at a hospital supply distributor on Claude Enterprise. He hears that Anthropic is adding a way to choose who can reach its support staff, and he worries that he'll lose his line to a real person unless somebody changes a setting in time.

No action is needed to keep that access. The Support contacts setting arrives with two defaults at launch: the feature is turned on, and Always include Admins and Owners is checked. This preserves existing behavior, so Admins and Owners keep access to Anthropic's human support without any configuration work. Other users get AI support unless they are added to a designated group. Kwame would lose human support if a Primary Owner or Owner unchecked that box or turned Support contacts off.